A missing `compaction` block, the summary that Claude API on-demand compaction (beta `compact-2026-09-04`) normally returns, is recoverable for every `stop_reason`. The application may keep its existing history, continue the conversation with no summary, and send another compaction request later. The failed attempt isn't free: it is billed and shows up in `usage.iterations`. When the API could not make a summarization call at all, the usage reported there is zero.